Members of a climbing gym book classes through a PHP chat feature. When the class calendar cannot be reached, the developer wants to examine the failure text and sometimes swap it for clearer wording before Claude gets it.

The PHP SDK's tool runner (beta), the helper that runs tools and manages conversation state, does not currently expose tool results before they are appended. Its default behaviour is automatic: an exception thrown from a tool's `run` closure is caught and sent to Claude as a tool result with `is_error: true`.

To inspect or replace that error content, use the manual `pushMessages()` pattern, the same pattern the PHP SDK uses for modifying tool results. If the gym only needs to know why the calendar call failed, it can catch and log the exception inside the closure before rethrowing it, since the PHP SDK does not log failed tools.